**Q: One of our repos hit its monthly spend limit for PR Steward. What happens to new PRs there, and what brings the paused ones back?**

While a repository is at its monthly spend limit, PR Steward doesn't start on any more pull requests in that repository.

Where PR Steward has paused, two things make it able to resume: you raise the limit in the repository's **Edit** dialog on the **Claude Ship** page, or the month's spend resets. After either one, it picks up at the next push or comment on the pull request. In a self-hosted environment it stops instead of pausing, so a person with write access has to start it again.

One exception applies: work that promotional credits cover continues past the repository's monthly spend limit.